**Q: I'm adding error handling around plugin deletion for our Claude Enterprise tooling. Are there endpoint-specific error codes, and where in the JSON do they show up?**

The Plugins API's Delete Plugin endpoint, `DELETE /v1/organizations/plugins/{plugin_id}`, has two listed error codes. `cmek_key_disabled` comes with HTTP status 400, and `sandbox_egress_restricted` comes with HTTP status 403. Each appears as the value of `error.details.error_code` in the response body, so read that field as well as the status.

Keep a fallback branch, because any method can also return the Claude API's general HTTP errors. Status alone can be ambiguous: trying to delete a Plugin synchronized from a repository also returns a 400, since only Plugins in a `manual` marketplace can be deleted here.